A release manager at a mobile app company swapped in a fresh token for the service Claude Code sessions use to upload builds. Afterwards her tracking sheet shows an identifier that no longer matches, and she fears she must reconnect everything by hand.

No reconnection is needed. Replacing the secret material of a Claude Code agent proxy credential is a rotation, recorded in the Compliance API feed (`GET /v1/compliance/activities`) as `ccr_agent_proxy_credential_rotated`. The replacement keeps the same name, the same agent proxy profile and the same allowed hosts, but it receives a new credential identifier. Everything that referenced the old credential now uses the replacement. Only her sheet is out of date: she should store the new identifier from the event's `credential_id` field. The event never contains the old or new secret.